The `anthropic-beta` header and the `safeguards` body field travel as a pair in Claude Code's requests. For auto mode's server-side checks to get through an LLM gateway, the gateway has to forward both of them unchanged. The Amazon Bedrock InvokeModel format differs in one respect: there the gateway forwards the `anthropic_beta` body field in place of the header.